After a practice run produces convincing designs, a biotech team lead starts drafting a plan that assumes similar results on her company's own protein. She wants to know how far the practice result carries over.

The README of the Binder Gauntlet sample, in Anthropic's life-sciences repository, answers directly. It calls the IgV domain of human PD-L1 a good first target because it is a single rigid domain with many public structures and a well-characterised functional face. Public complexes exist with both its natural partner, PD-1, and an engineered high-affinity partner, and these double as positive controls in Part 3 of `rubric.md`. The same qualities make it an *easy* target for structure-based design, so the README warns: "do not read a good run here as a forecast for your own targets." Her PD-L1 result therefore gives no forecast for her company's protein.